**Cloud environment (Claude Desktop, Code tab)**

Cloud is an environment option for Claude Code sessions started in the Code tab of Claude Desktop, where an environment means the place Claude executes. A Cloud session runs on Anthropic-managed infrastructure by default instead of on your own machine. Closing the Desktop app doesn't end it, because sessions in this environment continue after the app is closed.